A listed IP address lets self-hosted Claude Managed Agents reach a private Model Context Protocol (MCP) server directly by address. Add it to `mcp.allowed_hostnames`, apply the change, and write the same address in the agent's MCP server URL. The certificate that the MCP server presents has to include the address. Listing it also makes it a possible redirect target for your other allowed MCP servers, so those servers need to be ones you trust.